`HeaderMismatch` is the MCP error code that a server returns, with HTTP 400, when Streamable HTTP headers fail validation against the request body. SEP-2243 (created 2026-02-04) originally assigned it the number `-32001`. After the SEP became Final, the error-code allocation update in PR #2907 reassigned `HeaderMismatch` to `-32020`. Anyone implementing against the current Model Context Protocol specification should read each `-32001` in SEP-2243 as `-32020`.